`model_binding_mismatch` is the Claude API result for a conversation routed to a model that cannot read its earlier `thinking` blocks. It applies to preserved thinking, where a block's `signature` records the producing model as well as the conversation, on models such as Claude Fable 5.1 and Claude Mythos 5.1. A preserved-thinking migration report tracks these cases separately under "Reasoning lost by routing", listing the conversations, the turns affected, and the recommended routing decision.